One identity that changes with where Terraform runs, and one that never changes: a configuration for Anthropic's Terraform provider can hold both on the Claude API. The first is the unaliased block that sets only `organization_id = var.organization_id`; it uses the environment's credential, such as a federation profile named in `ANTHROPIC_PROFILE` or the active login. The fixed one needs an aliased block, as does every extra identity:

```hcl
provider "anthropic" {
  alias           = "research"
  organization_id = var.research_organization_id
  profile         = "research"
}
```

This block uses only the profile from `ant auth login --profile research`.